**I've built Minecraft bots before and want to read the game-side code in Anthropic's Agent Battle workshop. Am I right that it's all under `bot/`?**

That's the place. The `bot/` directory in `agent-battle/`, within the `anthropics/cwc-workshops` repository, contains three things: the mineflayer bot, the Minecraft server and the relay client. The relay explains how a cloud-run Claude Managed Agents agent can drive a bot on your machine. The bot connects outbound to the event server, and the cloud agent reaches it through that connection, so nothing on your machine is exposed to the internet and no tunnels are created. You don't need to edit `bot/` to compete, because the participant's interface is `my_agent.py`.